A fetched web page, a retrieved document, or a tool's raw output may contain sentences phrased as commands. In a Claude Messages API application, that material belongs in `tool_result` blocks, backed by the usual defenses against jailbreaks and prompt injection. Copying it directly into a `role: "system"` entry would elevate it to the operator's level, since supporting models such as Claude Fable 5.2 and Claude Haiku 5.5 read system content as operator instructions and obey it. Mid-conversation system messages should not hold untrusted content for this reason.